**Q: Before I schedule the user profile work for Claude in Microsoft Foundry, is there anything about our deployment that could change the plan?**

Yes: find out where it's hosted. A Claude in Microsoft Foundry deployment is hosted either on Anthropic or on Azure, and the documented user profile steps cover only the first case.

For a deployment hosted on Anthropic, you create the profiles in a Claude API organization, have your Anthropic account team link the organization holding your Foundry resource, and then send each ID in the `anthropic-user-profile-id` header to attribute requests to end customers.

For a deployment hosted on Azure, don't assume those steps carry over. Contact your Anthropic account team first, before any request goes out with a user profile ID.